**Recording states in the Zoom Video SDK for Linux**

Start, stop, pause, connecting and disk full are the five recording states that have a named constant in the Zoom Video SDK for Linux. The full-disk state is written `Recording_DiskFull` and the connecting state is `Recording_Connecting`, while the other three are `Recording_Start`, `Recording_Stop` and `Recording_Pause`. The Zoom plugin's Linux API reference, kept in Anthropic's knowledge-work-plugins repository, shows these constants grouped in the enum called `RecordingStatus`.

```cpp
enum RecordingStatus { Recording_Start, Recording_Stop, Recording_Pause,
                       Recording_Connecting, Recording_DiskFull };
```